# Design note: stable history for an image-heavy chat app on the Claude API

**Context.** Users attach many photos in plain user turns. The app targets Claude Opus 5.5, which has preserved thinking: a `thinking` block remains valid only if the conversation before it is replayed as originally sent. Even with photos downscaled at ingestion, this product needs a client-side cap on images. The design goal is to make edits rare and to eliminate accidental ones.

**Decision 1: a deterministic cap with headroom.** The set of stripped images is computed as a deterministic function of the append-only history. When the count crosses the cap, the app strips down to the cap minus a headroom. As an illustration, stripping exactly to the cap would remove an old image whenever a new one arrived at the limit; leaving room for N more means one crossing per N images. We accept the remaining cost: each crossing is an edit and discards the reasoning that follows it.

**Decision 2: the Files API for drifting bytes only.** Some content comes from URLs the app would fetch again, or uploads it would re-encode, so the bytes could differ between turns. That content is referenced by `file_id`. We rejected using `file_id` in place of the cap, because the Files API does not lower an image's token cost.

**Decision 3: no history rebuilt from domain objects.** Requests replay the stored wire bytes. ORM objects, dataclasses and "normalize" passes stay out of the replay path. A round trip through them can alter interior whitespace, reformat numbers, coerce keys, or turn a string into blocks and back. The check tolerates only a limited set of differences, so such drift could break thinking on turns where the cap removed nothing.